`ant auth status` shows an `expires` time, which matters to users of the `anthropic` Ruby gem through at least version 2.22.0. Those versions read an `ant auth login` sign-in and never renew it, so Claude API calls fail with a 401 once that time has passed. The sign-in itself is still good, so switching to an API key is unnecessary. Renew it with `ant models list`, and sign in again with `ant auth login` only if that command fails.

```bash
ant auth status
ant models list
```